**Tasks suited to code inside a Claude skill**

Building a dashboard, cleaning a dataset, batch editing files, pulling data from an external source, and editing a video are all jobs Claude can perform by running code packaged with a skill. They fall into four example groups: data work, document work, integrations with other tools, and media processing, which also takes in image transformation and audio generation. The Claude skill component that handles them is scripts.